**Hi! First retrieval project here. Our training library has long manuals that I split into passages, plus screenshots and recorded demos. I want to search all of it and pass the hits to Claude. Where do I start with Voyage AI models?**

Your library has two kinds of content, and Voyage AI has a model for each. For the manuals, use `voyage-context-4`, the choice for chunk-level and document-level retrieval. A chunk is one of those passages you split out, so this fits whether you want the matching passage or the matching manual. For the screenshots and demos, use `voyage-multimodal-3.5`, the choice for text, images and video. Both models come from Voyage AI by MongoDB, not from Anthropic, which offers no embedding model of its own.